**Python: which argument comes first in `work.stop()`?**

*First time using the anthropic SDK against a self-hosted Managed Agents environment. I have both IDs but not the call shape.*

The work item ID goes in positionally, and the environment ID follows as the `environment_id` keyword:

```python
import os

import anthropic

client = anthropic.Anthropic()

work = client.beta.environments.work.stop(
    os.environ["ANTHROPIC_WORK_ID"],
    environment_id=os.environ["ANTHROPIC_ENVIRONMENT_ID"],
)
print(work.state)
```

The last line prints the state of the returned work item. This beta call performs a graceful stop: the item moves to `stopping`, then to `stopped` once the worker confirms. Run it outside the worker host with your organization API key, and set `ANTHROPIC_WORK_ID` yourself first, because nothing sets it there automatically.